**We run Claude Code on Amazon Bedrock. I added a model version to `availableModels`, yet it's missing from `/model`. What did I get wrong?**

Probably nothing in the allowlist itself. On Amazon Bedrock, Google Cloud's Agent Platform, and Microsoft Foundry, listing a model ID in `availableModels` doesn't create a picker row for it unless the ID starts with `anthropic.`. Mantle model IDs carry that prefix, so they get a row.

For any other listed version that has no built-in row, add it to a `modelPicker` lineup as well as the allowlist. A `modelPicker` lineup accepts IDs written in your provider's format, so you can use the Bedrock form of the ID there.